**The chart-created environment key and its single renewal trigger**

The environment key that the self-hosted Claude Managed Agents Helm charts create is kept in the Secret `cma-environment` and has exactly one way to be renewed. Each run of the server chart's `helm upgrade` stores a new key in the Secret if the current one expires within 60 days. Nothing else renews it, and a run outside that window leaves it unrenewed. To see the expiry:

```bash
kubectl -n cma describe secret cma-environment
```